# Editing clinic: the last message of a Claude Fable 5 run

After several unwatched hours on a flaky test suite, an agent might close like this:

> retry-wrap → still red → seed-pin fix OK on 3/4. Ghost-path remains. I'll now rerun the integration suite.

Two separate things are wrong.

**The work is unfinished.** The closing sentence states an intent with no tool call behind it, a rare form of early stopping that Claude Fable 5 can show deep into a long session. Replying "continue" is enough, and a checkpoint instruction that defines when pausing is appropriate belongs in the prompt. In an autonomous pipeline, the suggested system reminder has the model inspect its last paragraph: a plan, analysis, question, list of next steps or promise about undone work means doing that work now with tool calls. The turn ends only when the task is complete or blocked on input only the user can provide. Offering follow-ups after finishing is fine.

**The wording suits the wrong reader.** Shorthand is fine between tool calls, but the final summary goes to a person who saw none of them. Claude Fable 5 can drift into such text in extended or agentic conversations, and a communication-style addendum mitigates it. The suggested addendum asks for a re-grounding rather than a continuation of the working thread: one sentence on the outcome, then supporting detail. Arrow chains, hyphen-stacked compounds and earlier invented labels such as "ghost-path" are out, each identifier gets its own plain-language clause, and clear wins over short.

A revised ending, written after the rerun:

> Three of the four flaky tests now pass reliably. I fixed them by setting a fixed random seed in `conftest.py`, the shared test setup file. The fourth fails because it reads a directory that no longer exists, and I need you to confirm the new location.